**Once I save the threat model, I can count on every Claude Security scan picking it up, yes? I was going to accept the draft as is.**

Slow down on both points. When `/claude-security:threat-model` shows its draft in Claude Code, check it before you choose **Yes**, since a wrong statement can hide a vulnerability from a later scan. Choosing **Yes** saves the file as `.claude-security/threat-model.md`.

The way to be sure that a Claude Security plugin scan reads it is to name the file in your scan request:

```text
/claude-security scan this repository, and read .claude-security/threat-model.md first
```

If you want patches from that scan, commit the file that you name instead of stashing it.